`event: message_stop` is an example of the named event type that every server-sent event (SSE) in a Claude Messages API stream carries. JSON data accompanies the name, and that data contains a `type` field with the matching value. The text delta below shows `content_block_delta` in both places.

```sse
event: content_block_delta
data: {"type": "content_block_delta","index": 0,"delta": {"type": "text_delta", "text": "ello frien"}}
```